Previewing and editing the sections of a design system moved from standalone Claude Design requires Claude to reorganize its files. That reorganization is irreversible, and a team's own navigation or interactive pages might not return in their earlier form, so a copy should be downloaded from the standalone version first. People with edit access to the design system start it with the "Finish setting up" option.